**Adding `zoom` and `scroll` to a driver that already rescales clicks. Do these need special coordinate handling?**

Very little. In the beta computer toolset for the Python and TypeScript SDKs, the `zoom` tool's `region` arrives in screenshot pixels, so multiply it by the factor you already apply to `coordinate` and `start_coordinate`. With 1280x720 screenshots of a 2560x1440 display, both corners double.

Returning the zoomed image changes nothing about later calls. On supported models such as `claude-opus-5-6`, the points Claude sends next still refer to the full screenshot, so keep your normal conversion.

A scroll that carries a `coordinate` converts the way a click does. A scroll or click that arrives without one acts wherever the cursor is, so skip the conversion for it.